**Fallback credit: beta on seven platform entries**

Fallback credit (header `fallback-credit-2026-07-01`) has beta status everywhere it is offered:

- Claude API
- Claude Platform on AWS
- Microsoft Foundry
- Amazon Bedrock
- Amazon Bedrock (bedrock-runtime)
- Claude Models on Google Cloud (Anthropic managed)
- Claude Models on Google Cloud (Google managed)

Amazon Bedrock, including bedrock-runtime, and the Google managed offering have no workspaces. On those platforms, the token that a refusal supplies for a retry is bound to the caller identity.